**Tool results in a multi-turn agent on the Claude API**

A tool result is the content that an application returns to Claude after running a tool call. In a multi-turn agent on the Claude API, that result becomes part of the message history and is part of the input on every later turn. Unless the application manages the history, a bulky result such as a 5,000-row CSV ledger keeps taking up significant space in the context window, even after the agent has pulled the insights it needed from it.